**Python variables that survive between requests**

With programmatic tool calling in the Claude beta Messages API, Python interpreter state can carry over from one request to the next, provided the requests reuse the container. Variable bindings are an example of what carries over. The feature is called REPL state persistence. The code execution tool version that adds it on top of `code_execution_20250825` is `code_execution_20260120`, whose `tools` entry has the type `BetaCodeExecutionTool20260120`.